**Is a streamed Claude response always just text?**

*My Python streaming code for the Claude API treats everything that comes back as answer text. A colleague said that's too simple. What else can be in there, and how do I see it?*

Your colleague is right. A streamed response can hold text, thinking blocks or tool use, and each kind calls for its own handling. To see them, iterate the object from `client.messages.stream()` itself. It yields events, and you branch on `event.type`:

```python
with client.messages.stream(
    model="claude-opus-5-6",
    max_tokens=64000,
    messages=[{"role": "user", "content": "Analyze this problem"}]
) as stream:
    for event in stream:
        if event.type == "content_block_start":
            print(event.content_block.type)
        elif event.type == "content_block_delta":
            print(event.delta.type)
```

`content_block_start` opens a new block, and `content_block_delta` carries incremental content.